During a repository cleanup, an engineer at a florist delivery startup considers cutting the versioning block out of the infrastructure code for its Claude-based card-message writer. He believes that Terraform's delete protection will catch any damage.

It would not. In the Enterprise Frontier Safeguards (EFS) Terraform file for a customer-held Amazon S3 bucket, the ownership controls, public access block, versioning, encryption, lifecycle configuration, four inventories and bucket policy each carry this, as do the bucket and its KMS key:

```hcl
lifecycle {
  prevent_destroy = true
}
```

Terraform refuses a plan that deletes or replaces them, `terraform destroy` included, but only while their blocks remain in the file. Once a block is deleted, the next apply destroys what it describes. To keep a resource but stop managing it, he first runs `terraform state rm` on it.

The IAM roles and their policies lack this protection. Removing only them is how Anthropic's access is ended.